**Briefing for workflow maintainers: Claude Code Action v0.x to v1.0**

*Reference.* The file `docs/migration-guide.md` in the anthropics/claude-code-action GitHub repository covers the move from v0.x to v1.0. It describes v1.0 as introducing intelligent mode detection and simplified configuration "while maintaining backward compatibility for most use cases."

*Stated improvements.* The guide lists three. Mode detection is automatic, so `mode` is no longer configured by hand. Configuration is simpler, with unified `prompt` and `claude_args` inputs. SDK alignment is better, through closer integration with the Claude Code CLI.

*Effect on inputs.* Several deprecated inputs are now passed as CLI flags within `claude_args`:

- `--max-turns` takes over from `max_turns`.
- `--model` takes over from `model`.
- `--allowedTools` and `--disallowedTools` take over from `allowed_tools` and `disallowed_tools`.
- `--mcp-config` takes over from `mcp_config`.

*Effect on interactive workflows.* A basic workflow that responds to @claude mentions loses its `mode: "tag"` line. Its old inputs are gathered in a multi-line block, one flag per line, as in the guide's example:

```yaml
claude_args: |
  --max-turns 10
  --append-system-prompt "Follow our coding standards"
  --allowedTools Edit,Read,Write
```

*Effect on automation workflows.* Version 1.0 adds an input named `track_progress` for workflows that have a `prompt` and need progress visibility. The guide credits it with preserving GitHub context, since every PR or issue detail, comment and attachment is included automatically. It also works alongside custom prompts: the text of `prompt` is injected as custom instructions and the context is kept. The input is limited to a listed set of pull request and issue events.